The string `thinking-binding-controls-2026-08-01` names the beta that accompanies the `thinking.block_binding` setting in Claude API requests to models with preserved thinking. It travels as a value of the `anthropic-beta` header:

```
anthropic-beta: thinking-binding-controls-2026-08-01
```

Setting and header have to arrive together. If a proxy removes the beta header but forwards `thinking.block_binding`, the request gets a 400 error.